To change a Claude Managed Agents session after it has been created, put the session's ID, as a string, in place of `session_id` in `/v1/sessions/{session_id}` and send a POST request to that path. For a session whose ID is `sesn_011CZkZAtmR3yMPDzynEDxu7`, the request line becomes `POST /v1/sessions/sesn_011CZkZAtmR3yMPDzynEDxu7`. This operation in the Claude API is named Update Session, and it is in beta.